A translation agency's upload filter misbehaves in three ways: a glossary shows up as `application/octet-stream`, a size comparison throws an error, and a rule for names ending in `-v1` misses a long filename.

All three follow from how Inference hooks (Claude Enterprise organizations only) fills in a file frame, the request asking a server to allow or deny an upload. File checks are in beta and require **Check files**.

`media_type` is best effort. Anthropic reads it from the file's bytes where possible and otherwise uses the caller's claim, with `application/octet-stream` when neither yields a type. `size_bytes` may be a number the caller reported, or `null` if Anthropic doesn't know the size when sending the frame, so the filter needs a null branch. `file_name` is the caller's name or a replacement set by the upload route. Long names can be cut, usually with the extension kept, which makes the characters just before the extension unreliable.